An insurance-claims summarizer calls Claude through Amazon Bedrock's InvokeModel API. Its developer copied a header line from the team's Claude API service to switch on a beta feature, yet responses look as if the beta was never requested.

InvokeModel does not read Claude beta names from a header. It reads them from the request body, in an array called `anthropic_beta`, with one name per element. The relevant part of the JSON body looks like this:

```json
{
  "anthropic_beta": [
    "thinking-binding-controls-2026-08-01",
    "mid-conversation-tool-changes-2026-07-01"
  ]
}
```

Two names make two elements. The names are spelled as on the Claude API, though not every platform accepts every beta. This body form belongs to InvokeModel: Claude in Amazon Bedrock on `bedrock-mantle` endpoints takes betas in the `anthropic-beta` header, as the Claude API does.